**Q: I resumed a session in the Python Agent SDK, got `stop_reason="tool_deferred_unavailable"`, then sent a follow-up prompt, and Claude seems to have ignored it. What's going on?**

That value on `ResultMessage` (alongside `subtype="success"` and `is_error=True`) means the session had a deferred tool call waiting, and the tool was no longer available at resume, for example because its MCP server wasn't connected. By default the call stays pending.

Your prompt wasn't ignored by Claude; by default it never reached Claude. This holds whether you pass the prompt with the resume or send it afterward, since both count the same.

You have two ways forward. Make the tool available and resume again without a prompt, and the pending call runs first. Or, to continue without the tool, drop the call.